The standard structure in the board-minutes skill (corporate-legal plugin, Anthropic's claude-for-legal repository) is an outline that Claude is to adapt to the user's house format. It begins with a header block giving the meeting type or committee, company name, date and location. The opening follows, then attendees, approval of previous minutes, one section per agenda item, adjournment and a signature block. The signature block has a line for the secretary, and some formats include a chair countersignature.